Retrieve and archive first, then delete: that is the order for a workflow that may remove content through the Compliance API, for instance to enforce data loss prevention rules. The sequence matters because removed content is gone for good, with no period in which it can be recovered. The operation in question is the hard-delete, issued by calling a Compliance API `DELETE` endpoint.